**One number to aim for, one number that stops output**

Bounding an agent's cost or latency on the Claude Messages API takes two settings with separate jobs. The first gives a supported model, for instance Claude Sonnet 5.6, a target so it can prioritize and finish gracefully across the loop; this is `task_budget`, in beta under the header `task-budgets-2026-03-13`. The second ends generation no matter what, guarding against runaway output in each request; this is `max_tokens`, set to a reasonable value. When the second one triggers, the response arrives truncated and reports `stop_reason: "max_tokens"`.